The NetDocuments plugin for Claude supports three kinds of work, according to its Claude marketplace listing: asking questions, generating playbooks, and drafting new documents based on the user's precedents. The listing attaches a condition to these uses, stating that they come "with full respect for your organization's permissions and governance policies." The plugin connects Claude to the user's NetDocuments repository, where it searches for and retrieves documents.